**What a one-line reminder prompt let through**

Anika is about to wire a dentist's booking app to Claude Platform, and her draft prompt is one line plus patient data. A Claude Academy example shows the risk, using this prompt:

```
Write a reminder for this appointment.

Patient: Dana Okafor
Date: Thursday, March 12
Time: 2:30 PM
Treatment: Root canal, second visit
```

Claude's recorded reply included "Root canal (second visit)", which other people could see on Dana's locked phone. It also offered tips on eating and arriving early, advice that should come from the dentist. The prompt never said others could see the text, nor what the reminder should cover.

Anika should state as context that the text can show on a locked phone, then add constraints telling Claude to omit the treatment name and any advice about the visit.